**Q: I'm building a thin HTTP client for Claude Managed Agents and had `PUT` or `PATCH` pencilled in for editing an agent. Which verb is correct?**

Use `POST`. An agent is the persisted, versioned object that holds the model, system prompt, tools, MCP servers and skills. It is updated with `POST /v1/agents/{id}`, the same path that you read with `GET`. The four routine calls are:

```
POST /v1/agents          create
GET  /v1/agents          list
GET  /v1/agents/{id}     get one agent
POST /v1/agents/{id}     update
```

An update that changes the agent creates a new immutable version, and one that changes nothing returns the current version. Agents have no delete operation. The remaining route, `POST /v1/agents/{id}/archive`, is permanent, and new sessions cannot reference an agent once it is archived.